**Q: How many layers of injection defense come built in with computer use, and what's left for me?**

Two come from Anthropic. Prompt injection means instructions hidden in content, such as a webpage, that try to redirect the model. First, the model is trained to resist it. Second, when you use the computer use tool with a supported model such as Claude Opus 5.5, classifiers automatically scan what the tool returns, including screenshots. On spotting a potential injection, they steer the model to check whether the instruction really came from you before it acts.

Your precautions remain important anyway: a dedicated VM or container with minimal privileges, no access to sensitive data, a domain allowlist, and human confirmation of consequential decisions.